**Runbook: answering a Safety Case from a Google Cloud Storage bucket**

Use this runbook when your Case bucket for Enterprise Frontier Safeguards (beta) is in Google Cloud Storage and was set up with the Terraform file from the Claude Console. In such a bucket, every path begins with a folder named after your Anthropic organization ID. A Safety Case is Anthropic's request to investigate a set of messages, and a response file is your team's answer.

1. **Write the response file.** The location includes the organization folder, which Amazon S3 paths don't have:

   ```text
   Google Cloud Storage: <organization ID>/review-responses/<case_id>.json
   Amazon S3:            review-responses/<case_id>.json
   ```

2. **Wait a day.** Anthropic picks up responses through a scheduled check.
3. **Open the Safety Case file under `review-cases/`.** The response is confirmed when `status.type` is `closed` and `status.reason.type` is `responded`.
4. **If `status.type` is still `open` after that day, inspect your file.** No alert about an invalid file will come from Anthropic, so the inspection is your team's job. Begin with these rules:
   - The file sits at the path in step 1.
   - The file name and the `case_id` field hold the same ID, which is the Safety Case's `id` and starts with `rvc_`.
   - The content is plain JSON of at most 256 kB, with no byte order mark and no key twice.
   - The fields `schema_version`, `case_id`, `submitted_at`, and `determination` are present.

   Further rules cover unlisted fields, policy categories, verdicts, and the bucket's default encryption.
5. **Replace the file with a corrected one,** then repeat steps 2 and 3.